# Better Stack in the Claude marketplace

Better Stack is one of the plugins listed in the Claude marketplace, where its page carries an "Add to Claude" link. The listing sums up Better Stack in one line: "Cloud hosting, observability, error tracking, real user monitoring, incident management, AI SRE and an MCP server."

Under the heading "What's included", the listing names the plugin's skills. Each skill is a guide or reference with a short description, and most descriptions also say when the skill should be loaded. Six skills are named:

- chart-alerts
- chart-generation
- chart-styling
- collector-queries
- connect-betterstack
- dashboard-builder

Two of these mark common entry points for a user. Setup belongs to connect-betterstack, whose job is to connect the Better Stack MCP server, the last item in the listing's one-line summary, and then confirm that it works. Its description says to use it when a user installs the Better Stack plugin or asks to set it up.

Dashboard work begins with dashboard-builder, a guide for building Better Stack dashboards. Two kinds of request call for it: a request to create a dashboard, and a request to add multiple charts in Better Stack.

The names of the other four skills indicate their subjects. Three begin with "chart-" and deal with alerts, chart creation and styling, while collector-queries holds metrics queries.